Hannah, a backend developer, installs Claude Code on a replacement work laptop and signs in with her personal account out of habit. Her employer has arranged with Anthropic that Claude Code prompts and replies are not stored, and she assumes that working on a company machine puts her session under that arrangement.

What counts is the login. Zero Data Retention (ZDR), available to qualified accounts on Claude for Enterprise, means Anthropic does not store Claude Code prompts and responses after the response returns, except where needed to comply with law or combat misuse. It applies to requests that authenticate into a ZDR-enabled organization. A session signed in with a personal account is not covered, and neither is one that uses an API key from a different organization.

Hannah gets coverage by signing in to Claude Code so that her requests authenticate into her employer's ZDR-enabled organization.